Chat, Code execution and file creation, Memory, and Web search are four capabilities that a custom role can grant or restrict on a Claude Enterprise plan. Chat gives access to chat on the web, desktop, and mobile apps. Code execution and file creation lets members run code and create files in conversations. Memory allows using memory across conversations, and Web search allows searching the web in conversations. Each must be enabled at the organization level before a role can grant it.